**Activity Feed events cover Bundle plugin edits**

Among the Claude Tag Activity Feed events is the one that a change to a Bundle's plugins records. A Claude Tag Bundle gives Claude tools in the Slack channels and workspaces it's attached to, and it can load plugins that add skills, hooks, and MCP servers to Claude's sessions. Changing that set of plugins produces the event. Developers who manage plugins with the Claude Tag API, a beta offered to Claude Enterprise organizations only, can look the event up in the Activity Feed events reference.